`get-count` is a demo tool in the Model Context Protocol (MCP) `everything` server, added for SEP-2106, a proposal created on 2026-01-06 and now Final. It returns a raw number that is not wrapped in an object. Its `outputSchema`, the schema for the tool's result, has a primitive type at the root:

```typescript
z.number()
```

Its `structuredContent`, the field holding the structured result, is the direct primitive `42`. Under SEP-2106, a server that returns a primitive there must also emit a `TextContent` block containing the serialized JSON, since older clients may reject non-object values.